**`safeguards` still sent from an embedded Claude Code**

A `safeguards` request field and its accompanying `anthropic-beta` value can appear on Claude Code traffic even though `CLAUDE_CODE_DISABLE_EXPERIMENTAL_BETAS` is set. They belong to the classifier review that auto mode requests from the server. On Amazon Bedrock, Google Cloud's Agent Platform, Microsoft Foundry and a Claude apps gateway, disabling experimental betas doesn't halt that review when Claude Code runs inside a host platform that has set a particular variable. That variable is `CLAUDE_CODE_PROVIDER_MANAGED_BY_HOST`.